**I figured the PubMed connector would be a paid add-on for Claude, or that I'd have to pay PubMed itself. What does it cost?**

Nothing. The PubMed connector, which lets Claude search and read biomedical literature from the PubMed database, is free for all Claude users. PubMed itself is also free, since it is a public resource provided by the U.S. National Library of Medicine.

Free does not mean that every paper can be read in full, though. Full text is available only for articles in PubMed Central, the free full-text archive. For other papers, Claude can provide metadata such as the abstract, if available, and a link.